**The `claims` map in a federation rule**

`claims` is a map in a Workload Identity Federation rule on Claude Platform. Each key in it is checked against the top-level claim with the same name in the JWT being exchanged. A key named `team`, for instance, is compared with the token's top-level `team` claim. When debugging a denied exchange, decode the JWT and go through every key in the map this way.